`/brand-voice:discover-brand`, a command in Tribe AI's Brand Voice plugin for Claude Cowork, counts Google Drive, Microsoft 365 and Box as primary file storage. If none of those three is connected, this check does not stop discovery, but Claude is told to warn the user: "None of your primary file storage platforms are connected. Brand documents frequently live on these. Discovery will proceed but results may have significant gaps."